Owen reviews pull requests for an insurance broker's agent platform. A colleague has turned the claims-status subagent into instructions for the main agent, and Owen wants a short list of things to confirm before approving it.

Anthropic's single agent loop kit ends its skill template, `skill/templates/skill-template.md`, with a pre-ship checklist inside an HTML comment. In the kit, a "fold" means turning a subagent into a skill and tools in the main agent.

```markdown
<!--
Before this ships:
- Owner (a named person):
- Eval that covers it (path):
- With and without test: score with the skill ___, without ___. If they match, delete the skill.
- Came from subagent / prompt (path at the commit before the fold):
-->
```

Owen checks four entries: an owner who is a named person, the path of the eval that covers the skill, the scores with and without the skill, and the path of the subagent or prompt it came from, taken at the commit before the fold.